Turning Claude off in one Slack channel, one workspace, or every channel is possible without the Owner role on the Enterprise plan. For a channel or workspace, use its **Enable Claude Tag** switch; for all channels, use **Respond in all channels** on the **Slack** page. A custom role with the **Claude Tag Admin** permission grants access to those switches. It doesn't grant access to **Enable Claude Tag in Slack**, which only an Owner can change.